**Q: I heard Clay's customers thought Claude's emails read less like a machine wrote them. Is that accurate?**

That matches what Clay reported. In Anthropic's case study on the sales outreach platform, Mishti Sharma, Clay's Head of Product Marketing, said, "Customers regularly mention that emails generated via Claude sound more human and natural as compared to those written by other LLMs." The case study also says Clay customers often reported that Claude was the model that performed best for crafting reliable, personalized email messaging. Both statements relay customer feedback and refer to Claude without naming a version. The model the case study identifies as especially popular with Clay users is Claude 3 Haiku.